**What remains once requests to the new model succeed**

Error-free responses from `claude-fable-5-2` do not finish a migration from Claude Fable 5.1. System prompts, skills, and other carried-over instructions were written with earlier models in mind and need checking. Cost and latency numbers need fresh baselines on Claude Fable 5.2. The effort level, which sets thinking depth, needs retesting against your own evals, and the procedure for that is a repeat of the effort sweep.